`ReviewExpiryDays` can still be set once your Amazon S3 bucket and its IAM roles exist, and nothing else in that setup can change. The rule belongs to customer-owned storage in Enterprise Frontier Safeguards (EFS, in beta), which stores Sealed Safety Data in your own cloud account. Leave four things exactly as created: the bucket, the bucket policy, the policy on the bucket's KMS key, and the roles. Anthropic's checks fail when they find any other change.